While revising chapter nine of her novel with Claude, Amara noticed a line she hadn't seen before: "5-hour limit resets [time] - continuing with usage credits." Claude was still answering, and she wondered whether she had hit a limit or not.

She had. Amara is on a paid Claude plan with usage credits enabled in Usage settings, so reaching a plan limit moves her requests to pay-as-you-go pricing. In that situation Claude shows either the message she saw or "Now using credits. Your plan limit resets [day] at [time]".

These notices take the place of the limit-reached errors, such as "5-hour limit reached - resets [time]", that people without usage credits get. Amara can keep editing on credits until she reaches her monthly spend limit or her balance runs out with auto-reload off.